Files you attached while working with Claude can reach your colleagues even though you meant to send only the finished artifact. On Team and Enterprise plans, viewers of an artifact made in a chat gain access to that chat's attachments and files too, so look through them for anything sensitive first. This happens when you share a legacy artifact, the name for a chat-made artifact, which shows the "Share & copy link" option.